**Q: I assumed org-wide Claude Approvals rules were a floor that teams could only tighten. A repo added a looser rule and it won. Is that a bug?**

No, that is the default behavior. A rule in the organization policy (the `.claude/approvals.yml` in your config repository) uses `nested: overwrite` unless you set something else. Under `overwrite`, when a repository's own rule has a `verdict` and applies to a file, Claude Approvals uses that rule in place of the organization's. It doesn't matter whether the repository's rule is stricter or looser.

This organization rule has no `nested` key, so a repository can replace it:

```yaml
  - purpose: "By default, a change takes two people."
    paths: ["org:**", "!org:sandbox/**"]
    verdict: { claude: comments, seats: 2 }
```

To get the floor you expected, add `nested: inherit`, which makes a pull request meet both the organization's rule and the repository's rules.